Pleased with how custom jobs can answer "still working" and finish later, the author of a data pipeline agent tries the same trick for a slow shell command that Claude runs. The Messages API answers with a 400 `invalid_request_error` containing `only when the call's tool is a custom tool that the request defines`.

The "still working" reply is a running result, a `tool_result` with `status: "running"`, and it belongs to async tools. Only calls to custom tools that the request defines can be async. The bash tool isn't a custom tool, and neither is the wait tool, so calls to either one can't be async.

To repair the conversation, the developer finds the call through the path at the start of the error message and replaces that call's results in `messages` with one final result. As with any tool call, that result is sent once the tool has finished.